**Reading only the procedure that the task calls for**

Picture a document-modification Agent Skill on Claude Platform whose creation and editing procedures have each gained many steps. A user who wants to edit a file needs only the editing procedure, yet everything in `SKILL.md`, the Skill's main file, competes for context once loaded. The author can consider giving each procedure its own file and adding an instruction that directs Claude to the appropriate one based on the current task. Separate workflow files of this kind are meant for large or complicated workflows.